Your main agent's model supports async tools, yet creating the Claude Managed Agents (beta) session returns a 400 saying `does not support async tools`. Compare the model named in the message with the agents that your agent lists. The culprit may be a predefined agent in that list: the API checks each one's model at creation time, including an agent that the session would never start. Giving it a supported model, or leaving out `async_tools`, resolves the error.